**A session list that says "waiting" while work continues**

Gustavo watches non-interactive Claude Code sessions from a remote session list. One machine's sessions announce that Claude is waiting for input while a background agent is still busy. That machine runs a version older than v2.1.269.

From v2.1.269, the default avoids this. A non-interactive session keeps reporting a running status to its host past the end of a turn while background work, such as a background agent or a workflow run, is still live. A host that watches the status then doesn't announce a wait for input mid-work. Gustavo can upgrade, or on the earlier version set `CLAUDE_CODE_BG_TASKS_REPORT_RUNNING` to `1` to hold the running status:

```bash
export CLAUDE_CODE_BG_TASKS_REPORT_RUNNING="1"
```

Background shell commands, such as a dev server, don't hold the running status.